`cache_control` on a system text block, in the Anthropic Python SDK, caches the system prompt separately from a conversation that threshold compaction (beta) may summarize. The call goes through `client.beta.messages.create`, names the `compact-2026-01-12` beta, and enables the `compact_20260112` edit. `system` is a list of text blocks so that the breakpoint has a place to go.

```python
client = anthropic.Anthropic()
response = client.beta.messages.create(
    betas=["compact-2026-01-12"],
    model="claude-opus-5-6",
    max_tokens=16000,
    system=[
        {
            "type": "text",
            "text": "You are a support agent for Acme. Keep replies short.",
            "cache_control": {"type": "ephemeral"},
        }
    ],
    messages=[{"role": "user", "content": "Where is my order?"}],
    context_management={"edits": [{"type": "compact_20260112"}]},
)
```